Before members of a Team or Enterprise organization can link work accounts to Claude, the Microsoft 365 connector must be added and a Microsoft Entra Global Administrator must approve it. Adding starts at claude.ai/admin-settings/connectors, the **Organization settings > Connectors** page. There, **Add** followed by **All available** leads to **Microsoft 365**, and the directory opened from that page does so when **Add** is absent. An option like **Make available to org members** or **Connect for your team**, possibly under **Admin**, comes next. The last step is reading the **Microsoft Entra Admin setup required** notice and selecting **I understand**.